Who gets to declare an incident's severity when Claude is investigating? A person does, specifically the one the team's oncall memory names for that role. Claude's part stops at recommending a level or proposing that it change. This split between recommending and declaring is written into the severity guidance of the `incident-investigate` checklists, which ship with the claude-tag-oncall plugin.